**Sending text, images or documents to a deployment's sessions**

Text, pictures and documents reach a newly created session as content blocks inside a user message. In the Claude API's beta Managed Agents, the block types are `text`, `image` and `document`, plus a fourth, `redacted`, which marks the place of content that Anthropic model policy has withheld. These blocks make up the `content` array of a `user.message` event, which goes in the `initial_events` parameter of Create Deployment (`POST /v1/deployments`).